**Why should a receiving skill in Claude for Manufacturing care whether an input was read or inferred?**

Because it has to report that distinction itself. In the plugin's handoff contracts, which define what one skill emits and another consumes, the consumer is entitled to know which of its inputs were read from a source and which were inferred by the producer. The stated reason is that the consumer has to say so in its own output. For that, the contracts require each derived field, meaning anything the producer worked out, to carry its provenance: the file, page, record or prior job behind it. That information is what lets the consuming skill pass the read-or-inferred distinction on.